**Decision guide: does a contact task fall within what Hunter does?**

Hunter is a plugin in the Claude marketplace, listed at claude.com/marketplace/plugins/hunter. The questions below match common contact tasks against the capabilities that its listing claims. In every case the work is described as happening directly in Claude.

*Is the goal to get someone's work email, or to check one already in hand?* Both are covered. Hunter finds professional email addresses, and it verifies them.

*Is the starting point a domain instead of a person's name?* Searching contacts by domain is one of the plugin's stated functions, so a domain can serve as the search key.

*Is a record thin on detail?* Hunter offers enrichment, the adding of data to a record, for two kinds of subject: companies and people.

*Have the contacts piled up and need sorting?* The marketplace listing says that Hunter organizes leads (prospective contacts) and lists.

*Is it time to reach out?* Running outreach sequences is also among the capabilities that the listing gives for Hunter.

*Do the results need to leave Claude for another system?* According to the listing, Hunter can push to the user's CRM, short for customer relationship management system.

A task that spans several of these questions still fits the description. A user who starts from a company's domain, looks up contacts there, verifies their addresses, enriches the records, arranges them in a list, runs a sequence and sends the results to a CRM would be using capabilities that the Hunter listing names at each step.